**Order of work for untested patches**

Since none of the patches has been tested, the recommended handling starts with reading each one before applying it. The patch that adds the regression suite is applied first. The suite is then run once before the patches that it tests are applied, and again afterward. When to apply anything is the user's decision, as every proposed change arrives as a patch file. This guidance covers the attack surface analysis in the Claude Security plugin for Claude Code.